# Before and after: editing an unfinished turn by hand

A request with Resumable Messages (beta, Claude API) left this `assistant` message unfinished, and no usable resumption token exists. No call was skipped and there was no refusal.

```text
assistant:
  tool_use          get_inventory (no result yet)
  server_tool_use   (no result)
  connector_text    (no tool call or fallback block after it)
  text, incomplete  "Stock is lowest in"
```

Tokenless requests have limits on how `messages` may end. A final server tool call, server tool result or incomplete `thinking` block returns the 400 code `resumption_token_required`, and so does a message-thread continue request from a paused response with empty `messages`. With no token to send, the developer continues without one, here by asking Claude to continue. The turn is prepared first:

```text
assistant:
  tool_use      get_inventory
  text          "Stock is lowest in"
user:
  tool_result   for get_inventory
  text          "Please continue."
```

Four edits produced this version:

1. The `user` message, which follows the complete blocks, opens with a `tool_result` for every `tool_use` block. Skipped calls are exempt. Had the turn ended in a refusal, the results would be error results and the calls would not be run.
2. The `server_tool_use` block is gone because it had no result and wasn't skipped. An `mcp_tool_use` block in that state would go too.
3. The `connector_text` block is gone because neither a tool call nor a `fallback` block followed it.
4. The partial sentence was copied into a `text` block that closes the `assistant` message. Without that copy, Claude doesn't see the incomplete block.